Who took this course? A theater company's crew roster needs a name next to each Claude course record, and the developer is looking for something reliable to join on.

Each Claude Academy enrollment from the Admin API carries an `actor` object:

```json
{
  "type": "user_actor",
  "user_id": "user_01J3K4L5M6N7P8",
  "email_address": "sam@example.com"
}
```

`user_actor` denotes a member. Its `user_id` is the same ID that List members returns, which makes it the natural key for the roster. `email_address` is the member's verified address and is `null` for a member who has none, so the roster needs a fallback for that column. Both fields belong to `user_actor` only, and Anthropic can add other actor types. The code should check that `actor.type` equals `user_actor` before reading either field and handle any other type separately.